**Briefing for People Ops teams: people data and workforce insights in Windmill HR**

**What it is.** Windmill HR is a connector in the Claude marketplace. Its listing calls Windmill "the AI-powered performance review platform for People Ops teams" and says that the connector brings the entire review workflow into Claude. The stated aim is that users ask for what they need in plain language and no longer click through dashboards to get it. Two of the listed features concern the workforce as a whole, and they are the subject of this briefing.

**People data.** This feature both reads and changes information. Users can query employees and update them, manage groups, and invite members to the workspace.

**Related tools.** The tool list names employees and members separately. On the employee side it includes `employees_count`, `employees_query`, `employees_update` and `employees_groups_load`. On the member side it includes `members_count`, `members_query` and `members_invite`. Each side has a count tool and a query tool. Among these seven names, an update tool appears only under employees and an invite tool only under members.

**Workforce insights.** The second feature is for analysis. The connector can query aggregated stats, and it can surface each person's top collaborators. For the collaborator view, the method that the listing names is organizational network analysis, and the connector's tools include one called `ona_collaborators_top_query`.